**Is changing the org-wide default the only way to pick the environment for a Claude Tag channel? I'd rather not affect everybody.**

It's one of two ways. A Claude Tag channel can be pointed at a cloud environment, the configuration that a Claude Code cloud session runs in, by either of these methods:

* **Organization default**: set a shared or self-hosted environment as the organization's default environment at claude.ai/admin-settings/claude-code. Owners choose this default.
* **Pinning**: pin an environment to the channel in the Claude Tag admin settings.

Since you want to leave the organization's default alone, pin the environment to that channel. A common reason to do so is a shared environment whose setup script installs a toolchain that isn't pre-installed.